A file that should expire on its own after somewhere between 1 hour and 90 days needs that lifetime chosen during upload, because the Claude Files API does not let you change expiration later. Express the lifetime as an integer from 3,600 to 7,776,000 seconds and send it in the `expires_in_seconds` form field. File responses then report the moment as `expires_at` in RFC 3339 format, or `null` when no expiration was set. Requests carrying the older `files-api-2025-04-14` header don't return that timestamp.